**Q: So an open-label design can be defended under Anthropic's clinical-trial-protocol skill if the endpoint is objective?**

Yes. The skill in the anthropics/healthcare repository has Claude explain the blinding approach in subsection 4.2, Scientific Rationale for Study Design, and it ties the explanation to the type of endpoint. Blinding is presented as a way to minimize bias when endpoints are subjective, while open-label (unblinded) conduct can be acceptable when endpoints are objective.

That subsection also asks why the study runs as long as it does. The skill bases the duration on three things: the expected time to effect, the natural history of the disease, and similar trials.